**Asking about a picture inside a Message Batch**

To have a JPEG analyzed as part of a batch, make the user message's `content` a list of two blocks: the picture first, the question second. With the Message Batches API and the Anthropic Python SDK's `client.beta` methods, that message lives under the request's `params`. The question uses a block of type `"text"`. The picture, already encoded as `base64_string`, uses a block of type `"image"` whose `source` names `"base64"` and `"image/jpeg"`.

```python
import anthropic

client = anthropic.Anthropic()
content = [
    {
        "type": "image",
        "source": {"type": "base64", "media_type": "image/jpeg", "data": base64_string},
    },
    {"type": "text", "text": "What time of day does it appear to be?"},
]
response = client.beta.messages.batches.create(
    requests=[
        {
            "custom_id": "image-analysis",
            "params": {
                "model": "claude-sonnet-5-5",
                "max_tokens": 1024,
                "messages": [{"role": "user", "content": content}],
            },
        }
    ]
)
```